A consultant's managed laptop has stopped behaving like the rest of the fleet. Mei, who manages the devices, learns that he signed in to Claude.ai in Claude Desktop with a client's organization, one that configures the app in the Admin Console. The laptop now mostly follows that organization's configuration, even after restarts.

That move is possible when the MDM profile lacks `disableDeploymentModeChooser` (boolean, since version 1.3834.0). Set in the MDM profile of a third-party (3P) deployment, the key hides Claude.ai sign-in and also keeps that profile in charge. Placement matters: a value sent only by the bootstrap server does not keep the profile in charge.

```json
{ "disableDeploymentModeChooser": true }
```

If Mei wants to allow the move for certain organizations only, `forceLoginOrgUUID` in the profile limits it to the organizations it lists. The newer `deploymentMode` key replaces `disableDeploymentModeChooser` from version 4.16336.0.